SharedArrayBuffer is required for 720p video, gallery view and virtual background in the Zoom Meeting SDK for Web, according to the Zoom plugin's Meeting SDK web reference. A page can test whether it is available:

```javascript
const sabAvailable = typeof SharedArrayBuffer === 'function';
```

It is enabled by having the server send two headers, together called COOP/COEP:

```
Cross-Origin-Opener-Policy: same-origin
Cross-Origin-Embedder-Policy: require-corp
```